`parallel_tool_calls`, `tool_calls`, `function_call` and `tool_call_id` are all fully supported in Claude's OpenAI SDK compatibility layer. The first is a request field, the middle two belong to `assistant` messages, and the last belongs to `tool` messages. `tool_choice` is the tool-use field that comes with a limit. On some Claude models, forcing a call with `"required"` or with a named function returns a 400 error, and `"auto"` is the value to send to those models.